The velocity and reorder reference of the inventory-planner skill, in Anthropic's small-business plugin, explains why each reorder line displays its reasoning. It says that an owner approves a line in ten seconds when the reasoning is visible, with the sales rates, target, rounding and cost all laid out. By contrast, according to the reference, a bare "order 240" gets rebuilt by hand every time.